**Performance tips in the Zoom plugin's Layers API reference**

The Layers API reference in the Zoom plugin (anthropics/knowledge-work-plugins) lists seven performance tips for Zoom Apps SDK layouts. Animations should use `requestAnimationFrame`. Draw calls should be kept to a minimum and batched when possible. Complex backgrounds should be pre-rendered to a single canvas ImageData. zIndex values should stay low, in the 0–10 range. Unused elements should be cleared to free resources. Apps should be tested on lower-end hardware. Full-screen images should be tiled across the screen because of the HiDPI limitation: `drawImage()` does not directly support HiDPI image sizes.